Priya runs releases for a web shop. Her production pipeline should receive Anthropic credentials only when code is pushed to main in one repository, not from feature branches or other projects.

A federation rule in the Claude API enforces this. Created with `POST /v1/organizations/federation_rules`, the rule mints access tokens only for verified JWTs that satisfy its `match` conditions. The field `match.claims` holds exact-match pairs checked against top-level claims. The example rule `prod-deploy-pipeline` uses four:

```json
"match": {
  "claims": {
    "event_name": "push",
    "ref": "refs/heads/main",
    "repository_id": "123456789",
    "repository_owner_id": "987654321"
  }
}
```

`event_name` restricts the event to pushes, `ref` to the main branch, and the two IDs to one repository and its owner. Rules on well-known shared issuers (GitHub Actions, GitLab, Buildkite, Terraform Cloud, Google) must constrain tenant identity. Creating the rule requires an OAuth access token with the `org:admin` scope.